**Q: How do I see the versions of a Managed Agents agent from Go?**

Call `client.Beta.Agents.Versions.List` in the Anthropic Go SDK (anthropic-sdk-go). It sits in the SDK's beta namespace and takes a context, the agent's ID and an `anthropic.BetaAgentVersionListParams` value. The request it sends is GET /v1/agents/{agent_id}/versions.

```go
// params is an anthropic.BetaAgentVersionListParams
page, err := client.Beta.Agents.Versions.List(ctx, agentID, params)
```

The result is a `*pagination.PageCursor[anthropic.BetaManagedAgentsAgent]`, so each version arrives as a `BetaManagedAgentsAgent` value inside a paginated result. `List` is the only method under `client.Beta.Agents.Versions`. That group has no `Get`, `New` or `Delete` method to call.